**Q: I've built agents myself, so I'm curious: which model failures were blocking Emergent when it built its consumer coding platform?**

Anthropic's case study on Emergent lists three critical technical challenges, without naming the models involved. First, models forgot instructions within the same session: formatting requirements were specified and then ignored minutes later. Second, they wrote partial code with comments like "rest remains the same," which made the output unusable for actual development. The third was the most problematic. Emergent's agents needed to execute hundreds of terminal commands, and models consistently failed to maintain correct syntax and parameter ordering.